**I assumed the code of conduct in anthropics/claude-for-financial-advisors was just a list of things you can't do. Is that right?**

That is only half of it. The Code of Conduct in Anthropic's anthropics/claude-for-financial-advisors repository on GitHub also has an "Expected behavior" list, which asks five things of participants. They should use language that is welcoming and inclusive, and they should respect viewpoints and experiences that differ from their own. Constructive criticism is to be accepted gracefully. Participants are also asked to keep their focus on what is best for the community and the project, and to show empathy toward other members of the community. The prohibitions appear separately, under the heading "Unacceptable behavior."